As the enterprise administrator for Claude Code at an insurance software company, Helen has been getting questions from engineers about a survey that asks about session quality. Some want to know where it came from, and a few ask whether it can appear less often.

The survey arrived in Claude Code 2.1.76, released on March 14, 2026, which added a session quality survey. The release gave enterprise admins control over its sample rate through the `feedbackSurveyRate` setting.

Helen can tell the engineers that the survey is part of the product as of that version, and she can configure `feedbackSurveyRate` to change the rate at which it is sampled. Anyone unsure whether their installation includes the survey can run `claude --version` and compare the result with 2.1.76.